A developer who wants to deploy a Model Context Protocol (MCP) server on Google Cloud, or to begin writing servers and clients from scratch for MCP and the Agent-to-Agent protocol (A2A), will find both topics in one Anthropic and Google Cloud session. It also teaches the ways the two standards complement each other and advanced implementation patterns meant for production development. This on-demand webinar is "Deploying multi-agent systems using MCP and A2A with Claude on Vertex AI".